**Q: I'm on the Pro plan and use Claude Code most days. Do I have to pick Opus by hand, or is it what I get automatically?**

You get it automatically. With the release of Claude Opus 5.5, Anthropic changed Claude Code so that Pro plans and Team Standard plans default to Opus. The default is the model Claude Code uses when you haven't selected a different one. Anthropic named those two plans, Pro and Team Standard, for this change, and it applies in Claude Code. The same release also raised five-hour usage limits on Pro, Max, Team, and seat-based Enterprise plans.